A lab-notebook summarizer handles the moment when a customer returns from approving a connection. Its code compares the issuer value only when one shows up and lets the request through otherwise.

That is too lenient for Claude Platform OAuth, which is in beta. After approval, `auth.claude.com` redirects the browser to the app's `redirect_uri` with three query parameters: `code`, `state` and `iss`. The app checks that `state` equals the value it sent. It checks that `iss` is present and that it equals `https://identity.anthropic.com/users`, which is not the host of the endpoints. In Python:

```python
if params.get("state") != sent_state:
    raise ValueError("state mismatch")
if params.get("iss") != "https://identity.anthropic.com/users":
    raise ValueError("iss missing or wrong")
```

The authorization `code` is then exchanged at the token endpoint, `https://auth.claude.com/v1/oauth/token`.